A payment-integrity analyst at a health plan has a claims export ready to screen and realizes that the checks need something to compare it with: coding edits, exclusion lists, fee schedules, coverage rules. Collecting those by hand from many government sites looks like a long job.

The fraud-detection skill in the healthcare plugin of Anthropic's GitHub repository anthropics/healthcare gathers this material with one script. Its detectors, the deterministic checks that flag suspicious claims, work by joining claims against about 32 public reference tables stored in `reference.duckdb`. The skill also uses prose policy documents kept in `policy/`. A single command fetches all of this reference data for a chosen quarter:

```
node scripts/fetch-reference.js <quarter>
```

The analyst replaces `<quarter>` with the quarter wanted, and the run retrieves both the tables and the policy documents.